**Practice set: accepted or `400`?**

Each request below goes to the usage or cost endpoint of Claude's usage and cost analytics API, whose project and tag reports are in beta (header `analytics-usage-cost-2026-08-24`). A "parent key" reports across child organizations. A "child key" is one organization's Analytics API key. `claude_apps` selects chat and session tags. Assume that `ending_at` is always set.

1. *Parent key, `group_by[]=claude_project_id`, `1d` buckets, 31 days, every organization read has access to project tags.* Accepted. This is the longest range that a parent key can use for this grouping.

2. *Same as 1, plus `group_by[]=model`, over 2 days.* `400`. A parent key can't add another dimension to a project grouping, however short the range.

3. *Same as 1, with `1h` buckets over 2 days.* `400`. For a parent key grouping by project, `time_bucket_width` is `1d` or unset.

4. *Parent key, filter `claude_project_ids[]=claude_proj_...`, one organization read lacks access to project tags.* `400`. List the remaining organizations in `organization_ids[]` (`organization_ids` in the SDK; `organizationIds` in Java, `organizationIDs` in PHP, `OrganizationIds` in C#, `OrganizationIDs` in Go) to exclude it.

5. *Child key, `group_by[]=tags.claude_apps[cost_code]` and `group_by[]=claude_project_id`, `1h` buckets, 1 day.* `400`. That pairing requires `1d` or no bucket width.

6. *Child key, `tags.claude_apps[cost_code]` and `tags.claude_project[cost_code]` both in `group_by[]`, `1d` buckets, 7 days.* `400`. Combining a `claude_apps` tag with any other tag brings in the limits for grouping with another dimension, so 3 days is the maximum. Split the week into shorter requests.

7. *Child key, three `claude_apps` tags and three project tags in `group_by[]`, `1d` buckets, 3 days.* `400`. The two kinds count together toward five tags. Dropping one fixes it, and neither kind counts toward the separate limit of five dimensions.